A community theater's box-office assistant calls a refund function the developer wrote. The developer set a permission policy on it, but the handler issues every refund the moment a call arrives, without looking at what the policy decided.

In Claude Managed Agents (beta), that function is a custom tool, and custom tools run in your application, not in the sandbox or on Anthropic's servers. Your code is what limits them. The tool's permission policy limits them too, but only if your code acts on each call's outcome.

The handler needs to check the outcome of every call and issue the refund only when that outcome permits it. Other safeguards, such as a maximum refund amount, also belong in the theater's code, because Managed Agents security settings do not secure custom tools.